Delphine, a grant writer, opens Claude one morning and sees that the message box no longer offers "Chat" and "Cowork" options. She wants to edit the standing note that tells Claude her preferred tone and format, and isn't sure where it went.

She now has the new Claude experience, which combines chat and Claude Cowork. It is rolling out to Pro, Max, and Ultra plans, and on Team (in beta) and Enterprise plans it's available where **Chat and Cowork unified** is turned on. There, Cowork's Global instructions are part of **Instructions for Claude**, found in **Settings > Your Claude**, or in **Settings > Account** in the older Settings layout.

The scope is wider too: the instructions apply to every conversation, so Delphine should word them to suit quick questions as well as long tasks.